**A coworker swears a Claude API parameter is brand new, and I say it has been around for ages. What settles it?**

*There's a coffee riding on this.*

The Release Notes page settles it, because it holds the dated history of Claude Platform changes:

`https://platform.claude.com/docs/en/release-notes/overview.md`

Look through its recent entries for one that names the parameter. Entries come with dates, so a match tells you both that something was added or changed and when. The same page answers the equivalent question for a model, a feature or a default value. Since this URL ends in `.md`, fetching it with `curl` or a web fetch tool returns Markdown, which is easy to search for the parameter's name.